A product manager wants to see by lunchtime whether software can turn a recorded conversation into useful follow-up questions. Her team's customer calls aren't online anywhere yet, so she assumes the trial has to wait.

She can start now with the Claude Cookbook's Deepgram notebook (Python, published April 10, 2024), which transcribes audio with Deepgram and passes the text to Claude for interview questions. It ships with a sample recording provided by Deepgram already filled in as the default:

```python
AUDIO_FILE_URL = "https://static.deepgram.com/examples/nasa-spacewalk-interview.wav"
```

Leaving that line unchanged lets her run the whole pipeline on the sample, provided she has entered her Deepgram API key and her Claude API key. The notebook works with any audio file reachable by URL, so once a call recording is hosted on a server she swaps its address into `AUDIO_FILE_URL` and runs the cells again.